**Q: The overnight run in Claude for Manufacturing has nobody watching it. Does it stop and wait when it hits something uncertain, or make the call itself?**

It is meant to do neither. The unattended overnight run, which the plugin calls Chain 3, cannot ask anything because nobody is there to answer, and it must not block. It also must not decide for the user. The plugin's `approval-gates.md` file sets two firm limits on it: the run never applies a change silently, and it never presents a provisional figure as settled. Anything it had to rely on is left as a proposal for a person to accept or reject.